The launcher script for a comic publisher's lettering agent exports some job identifiers as environment variables and holds others in program variables. Its author assumed she had to pick one approach. The single-item method of `EnvironmentWorker`, used with self-hosted sandboxes in Claude Managed Agents (beta), accepts a mix.

In TypeScript, `handleItem()` can be passed `workId`, `sessionId`, `environmentId`, and `workSecret`. Python's `handle_item()` names them `work_id`, `session_id`, `environment_id`, and `work_secret`, and Go's `HandleItem()` uses `WorkID`, `SessionID`, `EnvironmentID`, and `WorkSecret`. Each value left out is read from its matching `ANTHROPIC_*` variable: `ANTHROPIC_WORK_ID`, `ANTHROPIC_SESSION_ID`, `ANTHROPIC_ENVIRONMENT_ID`, or `ANTHROPIC_WORK_SECRET`. One caution applies under `ant beta:worker poll --on-work`: the poller supplies the work, session, and environment IDs to the script, but it does not set `ANTHROPIC_WORK_SECRET`, so she has to provide that one.